An engineer for a bank's internal IT helpdesk bot sends one request that names buckets in both `safeguards_storage` and `transcripts_storage`. It returns a 400 complaining about the second, and she assumes the first went through.

It did not. In customer-owned storage with Enterprise Frontier Safeguards (beta), when the Claude Admin API attach request for External Storage refuses the bucket in `transcripts_storage`, nothing changes, and the `safeguards_storage` in that request stays unattached as well.

The error decides her next move. If it says storage can't be attached for transcripts yet, or the `check` in `error.details.failed_checks` is `already_registered`, she contacts her Anthropic account team. The `transcripts_support` check has handling that differs by cloud. For any other check, she fixes what its `message` describes and resends. She can also send the same request without `transcripts_storage`; if accepted, only `safeguards_storage` is attached.